Many Claude models stream thinking blocks with no readable reasoning unless the request opts in. Claude Mythos Preview, along with Claude 4.7 and later models, defaults to sending no thinking text, so a developer who wants to see how Claude approached a problem must ask for the summary explicitly. In a streaming Messages API call, the opt-in is one key within the `thinking` parameter, written here in Python SDK form:

```python
thinking={"type": "adaptive", "display": "summarized"}
```

The `type` key selects adaptive thinking, where Claude determines whether to think, and `display: "summarized"` is what requests the summary.